A Claude Enterprise organization that wants members unable to submit skills or plugins to its organization library, while Owners keep adding organization-wide skills directly, sets Publishing to "Off". An organization with the opposite aim, where member submissions can go into the library with no reviewer in between, sets Publishing to "Open". The library is the place from which a skill or plugin can reach the whole organization.